Rate limits, a page of the Claude Console found at https://platform.claude.com/spending/rate-limits, is where an organization's limit for the web search tool can be viewed. The same page is the starting point for an increase: to request a higher web search rate limit, contact sales from it. The limit is worth knowing when using the Message Batches API, which throttles web search requests for each organization.